**Q: What's the suggested order of steps for an email-agent listener that clears out mail automatically, and for one that runs on a timer?**

Both appear as common patterns in the listener-creator skill of the email-agent demo, in Anthropic's claude-agent-sdk-demos repository. A listener is a TypeScript file that runs when a matching event occurs.

The Auto-Archive pattern applies a basic filter, archives the email, marks it as read, and optionally sends a notification. The two middle steps correspond to these context methods:

```typescript
await context.archiveEmail(emailId);
await context.markAsRead(emailId);
```

The Scheduled pattern runs at a specific time, queries emails, analyzes them, and sends a summary. Scheduled listeners require cron scheduler configuration outside the listener file.